**Schema match as proof that a tool call is complete?**

*Surely if strict mode keeps a call in the response, Claude finished writing it. Why would I look at the stop reason too?*

Matching the schema and being finished are different things in strict tool use (`strict: true` on a tool). If Claude's response ends at a stop sequence, a refusal, or the context window limit, it can keep a cut-off call as long as that call matches its schema, and a value inside it can be incomplete. Picture a tool that sends a message: the call passes validation while the message text ends partway through.

The stop reason settles it. Run tools only when `stop_reason` is `tool_use`, whatever calls the response happens to contain.